Two founders of a dermatology follow-up app disagree about signup. One wants the quick self-serve route; the other wants negotiated terms and believes that would settle which Claude API features may handle patient messages.

Either path sets up HIPAA readiness. Eligible organizations can enable it in the Claude Console with Anthropic's standard Business Associate Agreement (BAA); this self-serve configuration isn't available to an organization with a zero data retention (ZDR) arrangement. An organization that needs a negotiated or custom BAA contacts the Anthropic sales team (`claude.com/contact-sales`), and Anthropic executes the BAA and enables HIPAA readiness.

Neither path removes the feature check. The signed BAA is the official source of truth for which features are covered, and the founders must check it before sending protected health information (PHI) through a feature. A request that succeeds isn't proof of coverage.